**What the vidIQ plugin includes**

The vidIQ plugin for Claude, which works with live vidIQ creator intelligence on YouTube and short-form video, includes seven components:

- `vidiq-channel-audit`
- `vidiq-comment-insights`
- `vidiq-competitor-watchlist`
- `vidiq-get-started`
- `vidiq-new-upload-review`
- `vidiq-next-video-planner`
- `vidiq-mcp-specialist`

All seven appear under "What's included" on the plugin's listing in the Claude plugin marketplace, and every name begins with the prefix `vidiq-`.